**Zoom OAuth errors: `invalid_client`, `invalid_scope`, `access_denied`**

Three Zoom OAuth errors each have a cause and a fix in the authentication-flows guide of the partner-built Zoom plugin for Claude. `invalid_client` points to a wrong client ID or secret, so the credentials need verifying. `invalid_scope` appears when a scope is not approved for the app, and the fix is to check the app's scopes in Marketplace. `access_denied` means the user denied permission, which the app should handle gracefully in its UI.